A research lab's coordinator notices that a visiting scholar from another university has different permissions on a shared Claude artifact than she first set up. Nobody remembers making the change. The lab's administrator can trace it through the Compliance API, whose feed at `GET /v1/compliance/activities` includes the type `claude_artifact_invite_role_updated`.

This activity records a member changing the access level of an email invitation to an artifact for someone outside the organization. It covers both stages of an invitation's life: one still pending and one already accepted. The record is kept in the organization of the artifact's owner, and the member who made the change appears as the actor, which answers the coordinator's question. The request is:

```
GET /v1/compliance/activities?activity_types[]=claude_artifact_invite_role_updated
```